**The 30-second hold after a background task in Claude Code self-hosted sessions**

Between the end of a background task and the start of the turn that reads its result, a self-hosted Claude Code runner keeps treating the session as busy for 30 seconds by default. From v2.1.228, in the Team and Enterprise public beta of self-hosted environments, you change that period in milliseconds with the environment variable `SELF_HOSTED_RUNNER_BG_RESULT_GRACE_MS`, which has no CLI flag. Disabling it isn't possible: `0`, like any unusable value, restores `30000`.

```bash
export SELF_HOSTED_RUNNER_BG_RESULT_GRACE_MS=60000
```

This example lengthens the hold to one minute.